An executive reading a one-page briefing first gets 2-3 sentences on what they need to know and what to do about it. Next come bulleted findings, backed by a data point where one is available, and then a statement of what those findings mean for the company or team. In the template of the executive-briefing skill from anthropics/claude-agent-sdk-demos, these three parts are labelled Bottom Line, Key Findings and Implications.